**My webhook handler just received a `deployment_run` event. Do I need to list every run and search to get the details?**

There's no need to search, because the event already identifies the run. In Claude Managed Agents (beta), a deployment run is the record of one trigger attempt by a scheduled deployment, and a `deployment_run` webhook event carries that run's ID as its `data.id`. Put the value into the single-run endpoint:

```
GET /v1/deployment_runs/{deployment_run_id}
```

If `data.id` is `drun_01abc124`, for instance, request `GET /v1/deployment_runs/drun_01abc124`. On the run, check `session_id` for the session of a successful attempt, or `error.type` for the reason a failed attempt's session creation was rejected.